A wealth adviser notices that an earnings preview mentions an analyst upgrade and wants to read the original article before repeating it to a client. The earnings-preview-single skill from the S&P Global plugin gathers news, analyst ratings and consensus estimates through the Kensho Grounding `search` tool, and its appendix records three things per result: the key finding or excerpt, the query used, and the source URL the tool returned. The URL is mandatory and must be clickable so readers can reach the original:

```html
"[finding/excerpt]" — <a href="[URL]" target="_blank">[Source Title or Publication]</a>. Query: search("[query used]")
```

Sometimes a result comes back without a link. In that case the row states "Source URL not available" and still lists the search query, so the adviser can at least see how the finding was located.